**Q: Which call recorders and contact-data providers does Anthropic's knowledge-work-plugins sales plugin name? Is there a full list somewhere?**

Four call recorders are given as examples: Gong, Fireflies, Zoom and Otter.ai. Connecting one enables transcripts and call history.

Contact-data providers fall under the category called data enrichment, which supplies company and contact data. The examples there are Clay, ZoomInfo, Apollo, Lusha and Crunchbase.

For the full picture, read the plugin's `CONNECTORS.md` file. It lists every included server and other options, so it is the place to check which tools are included and what else works.